Running an overnight batch job that turns conference presentations into long text, Sofia has no screen on which to show words as they arrive. She needs only the finished reply from the Claude API, yet her requests are long enough that the Anthropic Python SDK requires streaming.

She can stream and still work with one complete message. `client.messages.stream` opens the stream as a context manager, and `stream.get_final_message()` returns the whole response. Joining the blocks whose type is `text` yields a single string. Here `messages` already holds her PDF and prompt:

```python
from anthropic import Anthropic

client = Anthropic()
MODEL_NAME = "claude-sonnet-5-5"

with client.messages.stream(model=MODEL_NAME, max_tokens=32000, messages=messages) as stream:
    narration_response = stream.get_final_message()

completion = "".join(block.text for block in narration_response.content if block.type == "text")
```

The Claude Cookbook recipe on charts, graphs and slide decks uses this pattern. Keeping the final message also lets Sofia check `narration_response.stop_reason` afterward.